Changing an agent's description should not require resending its model, prompt and tools, and in Claude Managed Agents it doesn't. A request to `POST /v1/agents/{id}` containing only `description` leaves the other stored fields alone. What is present does get overwritten: `model`, `system`, `name` and `description` each take the supplied value, while `tools`, `mcp_servers` and `skills` are swapped out as entire lists. These are the agent update semantics: omitted fields preserved, scalar fields replaced, array fields replaced wholesale.